To avoid duplicates, a consulting firm's archive job builds its own key for each Claude message from the session and the time. Messages start overwriting each other, and exported PDFs show replies ahead of the questions.

Both bugs trace to timestamps in the Compliance API's local session transcripts, available to Claude Enterprise organizations for sessions on users' machines. Every message reconstructed from the same inference call carries that call's timestamp, so consecutive messages often share one `created_at`. A prompt and the assistant's reply can both read `2026-07-09T14:02:11Z`.

The job should key on the message `id` (such as `clsm_01J4KpLmNoPqRsTuVwXyZaBc`), which is stable while the turn is retained. For sequence, it should preserve the order the messages endpoint returned, oldest first by default, and store that position rather than re-sort by timestamp.